A DevOps engineer at a grocery delivery company is writing a setup checklist for a job that loads inventory service keys for Claude to use in Slack. She wants to gather everything before the first run.

The job manages Claude Tag Bundle credentials, the secrets for outside services that a Bundle holds, through the Claude Tag API (beta, Claude Enterprise organizations only). Beyond the general Claude Tag API prerequisites, she needs three things:

- **Scopes.** The Enterprise Admin API key in `ANTHROPIC_API_KEY` needs `read:claude_tag` to read and `write:claude_tag` to make changes.
- **A Bundle ID.** She finds the Bundle to get its ID, which starts with `capp_`.
- **An attachment.** The Bundle is attached to each Slack channel or workspace where Claude should use its credentials.

Since her job adds credentials, its key needs `write:claude_tag`. A report that only lists them needs `read:claude_tag`.